The SurveyMonkey plugin for Claude, a marketplace integration for designing surveys, collecting responses and analyzing results, lists 20 tools. In the order shown on its listing, they are `add_page`, `add_question`, `create_survey`, `create_weblink_collector`, `delete_question`, `edit_question`, `generate_survey_plan`, `get_page`, `get_pages`, `get_question`, `get_question_types`, `get_questions`, `get_response_count`, `get_responses`, `get_server_info`, `get_survey`, `reorder_questions`, `search_surveys`, `update_survey` and `get_response_summary`.